**Q: Porting code from the Claude API to Microsoft Foundry. My document blocks use `"type": "file"` with a file ID. Safe to assume they carry over unchanged?**

Check your deployment type first. Microsoft Foundry has PDF support for all Claude models through the Messages API, but `file_id` sources come with a condition: they need a Hosted on Anthropic deployment. A `file_id` source is one that points to a PDF uploaded earlier with the Files API. In Python, with `file_upload` as the object the upload returned:

```python
{
    "type": "document",
    "source": {"type": "file", "file_id": file_upload.id},
}
```

If your Foundry deployment is Hosted on Anthropic, this source type is available to you. If it isn't, the `file_id` requirement isn't met; a base64 source carries the encoded PDF in the request with no file ID involved.